# Git worktrees and agents in Claude Code

A git worktree is an additional working directory attached to the same repository. Claude Code, Anthropic's agentic coding tool, built up its worktree support over versions 2.1.49, 2.1.50 and 2.1.63.

Version 2.1.49 provided two entry points. The `--worktree` flag, shortened to `-w`, starts Claude in an isolated git worktree:

```bash
claude --worktree
```

Subagents, meanwhile, gained support for `isolation: "worktree"`, which has them work in a temporary git worktree.

Version 2.1.50 made isolation declarative by accepting `isolation: worktree` in agent definitions. It also introduced two hook events, `WorktreeCreate` and `WorktreeRemove`, which enable custom VCS (version control system) setup and teardown when agent worktree isolation creates or removes worktrees. The `claude agents` CLI command, new in the same release, lists all configured agents.

Agent definitions had received another setting in 2.1.49. An agent marked `background: true` always runs as a background task. That release also added the Ctrl+F keybinding to kill background agents, with a two-press confirmation. The two definition settings are written as follows:

```yaml
isolation: worktree
background: true
```

Later releases dealt with what carries over between worktrees. Auto-memory, introduced in 2.1.59, is the feature by which Claude automatically saves useful context, and it is managed with `/memory`. Version 2.1.63 made auto memory and project configs shared across git worktrees of the same repository.